**Who controls the experience that MCP App entry points need**

Members of a Team or Enterprise organization see MCP Apps on Claude's Artifacts page only if they have the unified Claude experience, where chat and Cowork are combined. That experience is a condition for global entry points, the tool marks that make apps openable from the page. On these plans the decision belongs to an Owner or Primary Owner, who goes to **Organization settings > Capabilities** at claude.ai/admin-settings/capabilities and uses the setting named **Chat and Cowork unified**.